Rina maintains a small billing service, and every week she loses an afternoon to the same chore: opening files one by one, spotting the lines that crash on empty input, and patching them by hand. She wants a program that does the reading and the repair without her steering each step.

The Claude Agent SDK fits this job. It is Anthropic's kit for building AI agents that work autonomously, and it comes in a Python version and a TypeScript version. An agent built with it can read code, find bugs and fix them with no manual intervention.

Rina writes Python, so she installs the Python package:

```bash
pip install claude-agent-sdk
```

Her script then calls the SDK's `query` function with a prompt such as "Review utils.py for bugs that would cause crashes. Fix any issues you find." A TypeScript developer would install `@anthropic-ai/claude-agent-sdk` instead.